**Shape of an inline `mcpServers` object in `plugin.json`**

Inside a Claude Code plugin's `plugin.json` manifest, an inline `mcpServers` object uses the server's name as its key. The example in the plugin-dev manifest reference defines a server called `github` with three entries: `command` is `node`, `args` holds the path of the server script under `${CLAUDE_PLUGIN_ROOT}`, and `env` sets `GITHUB_TOKEN`.

```json
{
  "mcpServers": {
    "github": {
      "command": "node",
      "args": ["${CLAUDE_PLUGIN_ROOT}/servers/github-mcp.js"],
      "env": {
        "GITHUB_TOKEN": "${GITHUB_TOKEN}"
      }
    }
  }
}
```